**After a user ran `/clear` in Claude Code, the new session's first event had `event.sequence` in the hundreds. Shouldn't it restart at 0 for each session?**

It doesn't, because `event.sequence` on Claude Code's OpenTelemetry events is counted per Claude Code process, not per session. It's a 0-based counter for ordering events: it begins at 0 each time a process starts and counts up for as long as that process lives.

Running `/clear` assigns a new `session.id`, but the process is the same one, so the counter carries on from where it was. A session's first event therefore won't necessarily have `event.sequence` 0, and a high starting value after `/clear` doesn't by itself mean events were lost.